Placing a million tokens in the 1-hour prompt cache costs $4 on Claude Sonnet 5, 5.5 and 5.6, against $2.50 for the 5-minute cache. The same pair is $6 and $3.75 on Sonnet 4, 4.5 and 4.6, $8 and $5 on Opus 5.5 and 5.6, and $10 and $6.25 on Opus 4.5, 4.6, 4.7, 4.8 and 5. Fable 5.2 and Mythos 5.2 charge $16 and $10, while versions 5 and 5.1 of Fable and Mythos charge $20 and $12.50. Opus 4 and 4.1 charge $30 and $18.75. These are the 1h and 5m cache write rates.